A stock photo agency's caption search stores every item as a row of exactly 1024 numbers. The developer plans to test other models, perhaps with shorter rows to save space, and needs to know which ones will fit the existing storage.

That row length is the embedding dimension, the count of numbers in each vector. Claude Platform has no Anthropic embedding model, and this agency uses Voyage AI by MongoDB. Most Voyage AI embedding models, including `voyage-4`, `voyage-multimodal-3.5`, and `voyage-context-4`, default to 1024 dimensions and also support 256, 512, and 2048.

Four models break the pattern. `voyage-4-nano` defaults to 2048, with 256, 512, and 1024 available, so its default output would not match the agency's rows. `voyage-finance-2`, `voyage-law-2`, and `voyage-multimodal-3` offer only 1024, which fits today's storage but rules out the shorter rows.